**Connecting a Managed Agents agent to an MCP server: declaration and credentials**

MCP integration in Claude Managed Agents divides into two parts. The agent, a persistent object that holds the model and tools, declares which MCP server it uses and includes no authentication. The credentials for that server's URL live in a vault, which is a store for credentials, and each session attaches the vault it needs.

In the Claude PHP SDK, the agent side has two pieces. `mcpServers` lists the server by name and URL, and an MCP toolset entry in `tools` refers back to it. The `mcpServerName` value matches the `name` given to the server, here `github`.

```php
use Anthropic\Beta\Agents\BetaManagedAgentsMCPToolsetParams;
use Anthropic\Beta\Agents\BetaManagedAgentsURLMCPServerParams;
use Anthropic\Beta\Sessions\BetaManagedAgentsAgentParams;

$agent = $client->beta->agents->create(
    name: 'GitHub Assistant',
    model: 'claude-opus-5-6',
    mcpServers: [
        BetaManagedAgentsURLMCPServerParams::with(
            name: 'github',
            url: 'https://api.githubcopilot.com/mcp/',
        ),
    ],
    tools: [
        BetaManagedAgentsMCPToolsetParams::with(mcpServerName: 'github'),
    ],
);

$session = $client->beta->sessions->create(
    agent: BetaManagedAgentsAgentParams::with(
        id: $agent->id,
        version: $agent->version,
    ),
    environmentID: $environment->id,
    asyncTools: ['type' => 'enabled'],
    vaultIDs: [$vault->id],
);
```

The session side is the `vaultIDs` argument. It is an array of vault IDs, and `$vault` here is an existing vault that holds a credential for the GitHub MCP URL.

The imports come from two namespaces. The server and toolset classes belong to `Anthropic\Beta\Agents`, whereas `BetaManagedAgentsAgentParams`, despite its name, belongs to `Anthropic\Beta\Sessions`. These `::with()` calls need PHP SDK 1.0.0 or later, because earlier versions require a `type:` argument on most of them.